**A new mount, and sessions with memory stop starting**

After a read-only volume is added to the sandbox at `/mnt/memory/user-preferences`, work items for sessions that attach the "User Preferences" memory store begin to fail. The volume's contents are not the issue. Mounting it placed a directory at the location where the store is downloaded, and that location has to be free. In Claude Managed Agents self-hosted sandboxes (beta), the worker fails a work item whenever something already exists at a store's `mount_path`.